`version=agent.version` makes a Python agent update conditional in Claude Managed Agents (beta): the change applies only if the agent is still at the version last read. It is the recommended default for interactive callers. The value must be at least 1. A mismatch returns a 409 error, even when the fields sent already equal the stored values, and the remedy is to reread the agent and retry.

```python
updated_agent = client.beta.agents.update(
    agent.id,
    version=agent.version,
    system="You are a helpful coding agent. Always write tests.",
)
```